Backend developer Wei notices that his extraction reports stop partway through a heading, and the summary he requested never appears. No rewording of his prompt has helped.

The output cap is the setting to check. In the Claude Cookbook recipe "Using Haiku as a sub-agent", each Claude Haiku 5.5 extraction call in the Python SDK sets `max_tokens=2048`, the limit on response length in tokens:

```python
MODEL_NAME = "claude-haiku-5-5"
response = client.messages.create(model=MODEL_NAME, max_tokens=2048, messages=messages)
```

In the recipe's sample output, the report on Apple's Q4 FY23 PDF ends mid-sentence at the start of Gross Margin Analysis in section 6, on the words "Q4 FY23 vs. Q4 FY22 (Three Months". It therefore lacks the gross margin figures and the closing 3–5 sentence summary that the prompt asked for. Wei should compare his own `max_tokens` value with the length of the report he requests, and inspect the end of each response.